**Migrating from the Claude API to Claude Platform on AWS. Do all nine preserved thinking models carry over?**

Seven do. Preserved thinking determines whether Claude can use a thinking block sent back from an earlier turn, and on Claude Platform on AWS it's available for Claude Fable 5.2, Claude Fable 5.1, Claude Opus 5.6, Claude Opus 5.5, Claude Sonnet 5.6, Claude Sonnet 5.5, and Claude Haiku 5.5. That set is identical in the Messages API and in Managed Agents.

The two models that have preserved thinking on the Claude API but are absent from the Claude Platform on AWS set are Claude Mythos 5.2 and Claude Mythos 5.1. Don't confuse this platform with Amazon Bedrock or Amazon Bedrock (bedrock-runtime), which have their own model sets.